The clinical-trial-protocol skill in Anthropic's anthropics/healthcare repository tells Claude to justify an open-label design in protocol Section 6.4. The reasons it offers as examples are an objective endpoint that is not susceptible to bias, blinding that is not feasible (such as a device compared with medical therapy), and regulatory precedent for the indication. It also asks for bias mitigation through blinded outcome assessment and blinded data analysis.